After a merger, Nadia supports two companies on Claude Desktop on 3P. One uses Entra ID and the other uses Okta for the browser sign-in to the bootstrap server, which returns per-user settings. She wants to know whether one redirect setup fits both.

It doesn't. The `redirectPort` attribute of `bootstrapOidc` (since version 1.10628.0, MDM only) fixes the loopback port for the sign-in redirect. For Entra ID, which accepts any loopback port, she leaves it unset, and the app uses a free port each time. Okta requires an exact port match, so she sets one:

```json
{ "clientId": "desktop-okta", "issuer": "https://example.okta.com", "redirectPort": 8400 }
```

At Okta she registers `http://127.0.0.1:8400/callback`, following the form `http://127.0.0.1:<port>/callback`. If `redirectHost` is `localhost` instead of `127.0.0.1`, the form is `http://localhost:<port>/callback`. She should use `localhost` only if the provider's registered redirect URI specifies it.